**Different settings for one Claude call in a PHP application**

One request sometimes needs its own HTTP timeout while the application keeps using a shared client. A second `Anthropic\Client` isn't required for that. In the Claude API PHP SDK, the options array that the constructor takes can also be attached to the call itself, on `create()` or any of the other methods, under the same argument name, `requestOptions:`. Streaming is an exception to the example below, because `createStream()` ignores a per-request `'transporter'` and uses `'streamingTransporter'`.

```php
use GuzzleHttp\Client as GuzzleClient;

$message = $client->messages->create(
    model: 'claude-opus-5-6',
    maxTokens: 1024,
    messages: [['role' => 'user', 'content' => 'Summarize this paragraph.']],
    requestOptions: ['transporter' => new GuzzleClient(['timeout' => 5.0])],
);
```